**We're thinking of moving a workload from the Claude API to Claude Models on Google Cloud, the Google managed offering. It's still Claude, so our Access Transparency records carry over, right?**

They don't. Claude Models on Google Cloud (Google managed) is a partner-operated platform, and Access Transparency doesn't cover it. Amazon Bedrock is excluded for the same reason. On either platform, refer to that platform's own transparency controls instead of expecting `anthropic_access` events, which are the records of Anthropic employees viewing your content. Check the offering name carefully before you migrate: Claude Models on Google Cloud (Anthropic managed) is a separate offering, and it is one of the platforms where Access Transparency can turn on for a workspace.